During election week, reporters at a news outlet on Claude Enterprise click **Request more usage** in claude.ai, and the desk editor wants those asks on her phone with yes and no buttons. A developer is wiring up the small mobile app.

The spend limit increase requests resource of the Spend Limits API, available to Claude Enterprise organizations only, lists members' requests for a higher limit with the context needed to decide, and approves or denies each one:

```
GET  /v1/organizations/spend_limit_increase_requests
GET  /v1/organizations/spend_limit_increase_requests/{id}
POST /v1/organizations/spend_limit_increase_requests/{id}/approve
POST /v1/organizations/spend_limit_increase_requests/{id}/deny
```

The first call fills the inbox, the second opens one request, and the two `POST` calls back the buttons. The app needs an Enterprise Admin API key with `read:spend_limits` for the reads and `write:spend_limits` for the decisions. Requests themselves originate in claude.ai; the API does not create them.